**Q: I want to see how many tokens my organization has used over a stretch of dates. Is there a Claude API endpoint for that, and is it a POST with the dates in it?**

There is an endpoint for this, but it uses GET, not POST. The Claude API reference calls it "Get Token Usage Over Time" and documents it on the Usage Report page under the beta organization analytics endpoints. The method and path are:

```
GET /v1/organizations/analytics/usage_report
```

A call to it returns token usage over time across a date range. Before you build on it, note that Anthropic's documentation labels this endpoint [Legacy]. The full description reads: "[Legacy] Get token usage over time across a date range."